An organization that wants to see its Claude API spending day by day, in US dollars, can get those daily totals from a cost report. In the legacy Usage and Cost API, the call that produces the report is Get Cost Report, a GET request to `/v1/organizations/cost_report`. Because that whole API carries the legacy label, this path is one to recognize in existing code. Anyone building something new is directed to `GET /v1/organizations/analytics/cost` in the Usage and Cost Analytics API.